**`431` errors from the Claude apps gateway**

A `431` response from the Claude apps gateway means that a request's headers are too large. The gateway returns it when the headers total more than 256 KiB, or more than `limits.max_request_header_bytes` if the operator set that key. Gateway versions before v2.1.284 have a lower threshold and answer `431` above 16 KiB. The error can show up after sign-in for a developer who belongs to many groups in the identity provider (IdP).